Letting Anthropic distinguish individual people inside one customer company takes a second identifier, since the company's Claude API user profile represents the company and not whoever sent the prompt. Keep sending the company's profile ID and, optionally, add a per-person value to the Messages request. Don't confuse the location with the user profile's `metadata` field: the value belongs in the request's `metadata` object, as `metadata.user_id`.